Wrapped MCP tool results are untrusted input in Claude Managed Agents (beta), and so are the tool's name and description. When a self-hosted sandbox worker serves an MCP server's tools as custom tools, all three enter the model's context just as any other tool's would. From there they can influence how the agent uses the rest of its tools, including `bash`, which runs on the worker host. Wrap a server only if you operate it or trust it.